**I assumed lowering the review retention on our EFS bucket would only affect new files. Is that how it works?**

It reaches existing files too. In the Enterprise Frontier Safeguards (EFS) template, `ReviewExpiryDays` (1 to 9999, default "2555", about 7 years) drives the lifecycle rule on the `review-` prefix, counting from when a file was written or replaced. A lower number can expire older files and remove earlier versions.

Files expire even mid-review, so choose at least 8 days more than the time to respond to a case; ask Anthropic for that figure.

An expired, replaced or deleted file lingers as a noncurrent version for the same number of days again, or at most 3 for a summary. Deleting all its versions removes it at once.